**Q: Do I need to make an empty memory file before enabling `memory` in the freeform breakout?**

No. The `memory` tool category in the freeform breakout of Anthropic's Agent SDK workshop (anthropics/agent-sdk-workshop) creates its file, `memory_store.json`, automatically at runtime. That sets it apart from `knowledge`, `schedule`, `support` and `ops`, which are fed by JSON files that you add to the intentionally empty `02-breakouts/freeform/data` directory. A missing `memory_store.json` in a fresh checkout is therefore normal. If you enable `memory` together with `schedule`, for example, you supply `calendar.json` and leave `memory_store.json` to be generated during the run.